Claude for PowerPoint, the add-in for Pro, Max, Team, and Enterprise plans, converts bullet points into visuals: diagrams, process flows, or native PowerPoint charts. A user might ask, "Turn these bullets into a process flow diagram." The visuals that the add-in produces are not static images, so the user can edit them directly in PowerPoint after they are created.